A quiet inbox doesn't mean that no sessions were flagged in self-hosted Claude Managed Agents. Sessions rated **Medium risk** are flagged silently, and dismissed sessions (those whose flag an administrator removed) aren't emailed. Provided that email is set up, a message arrives from risk detection, the feature that reviews agent sessions for risky acts, in two situations: the daily check turned up new **High risk** sessions, or the feature paused an agent.